`reinitialize()` is one way for a TypeScript Agent SDK host to send a repeated `initialize` control request to a session that is already running, for example after a transport gap. Claude Code answers the request and then sends a `background_tasks_changed` snapshot of the background tasks currently live, including when there are none. The reconnecting host learns what is running right away and doesn't have to wait for the next membership change. Before Agent SDK v0.3.239, no snapshot followed a repeated `initialize`.